# Forum answer: "Can I swap old turns in my Claude message thread for a summary?"

**Question.** My research agent runs on message threads (beta, header `message-threads-2026-08-12`), so it sends only new messages each turn. The conversation has grown long. How do I replace the early turns with a summary?

**Answer.** You can't edit them. A thread is append-only, so compacting means starting a new thread from a summary. Either your code or the API can write that summary.

If you write it yourself, send it as an ordinary message in a new create request, together with `system` and `tools`. No extra beta header is needed, and it works on every model and platform that supports threads. The relevant fields look like this:

```json
{
  "model": "claude-sonnet-5-6",
  "thread": {"type": "create"},
  "system": "You are a research assistant.",
  "messages": [{"role": "user", "content": "Summary of our work so far: ..."}]
}
```

Include your `tools` in the same request, then continue from the new response `id`.

The API can instead write the summary when the conversation reaches a token threshold. A thread accepts one form of the `compact_20260112` edit on the Claude API, Claude Platform on AWS, and Claude in Microsoft Foundry. Compaction on demand is a separate feature and is not available with threads.

If you choose the threshold route, check your refusal handler. Normally, after `stop_reason: "refusal"` you don't continue the thread, because the API might already hold the refused turn and a continue request can't take it out. You create a new thread that leaves out or rewords the turn responsible. That rule doesn't cover a refused response containing a `compaction` block. There, the summary was refused and the API stored nothing.